**Q: We already forward Claude Code telemetry over OpenTelemetry. I figure that's enough to see how long each approval gate holds people up. Is that the measure Anthropic uses?**

It is. For approval-gate hooks, the scripts that run before Claude acts and can allow, ask or block, Anthropic's AI-native SDLC playbook names time spent waiting on each gate as the leading indicator. That wait is visible per gate because every hook decision is written to the OpenTelemetry export with a timestamp and an allow or block verdict. The playbook pairs it with a lagging indicator from a different system: the gate violations that reach production before and after hooks are introduced, taken from the incident tracker.